**Proxy configuration errors in Claude Code**

Only http and https URLs are accepted as Claude Code's proxy setting. When the configured value is something else, the user sees `The proxy setting (HTTPS_PROXY or ALL_PROXY) is not an http or https URL`. A timeout while connecting via the proxy is treated as a proxy configuration issue too and reads `Timed out connecting through the proxy`. The setting itself lives in `HTTPS_PROXY` or `ALL_PROXY`.